A developer building a study-group assistant wants to keep a record of what people type into the meeting's side conversation, along with who wrote each line. The Zoom plugin, a partner-built Claude plugin in Anthropic's knowledge-work-plugins repository, covers this in its media types reference for RTMS, which describes audio, video, transcript, chat and screen share data formats.

In-meeting chat messages arrive through the `chat` event. The handler registered on `RTMSManager` receives `text`, `userName` and `timestamp`:

```javascript
RTMSManager.on('chat', ({ text, userName, timestamp }) => {
  console.log(`[Chat] ${userName}: ${text}`);
  saveChatMessage(userName, text);
});
```

The example handler does two things. It logs each message with a `[Chat]` prefix followed by the sender's name and the message, and it passes the name and text to `saveChatMessage(userName, text)` for storage. Chat data in RTMS is JSON text.